The dashboard Omar built for a farm cooperative goes blank while Claude prepares the arguments for a weather lookup. He would like to show those arguments on screen as they form and still get the finished call at the end.

Streaming tools in the Anthropic Ruby SDK deliver tool input as it streams. He passes `tools:` to `client.messages.stream`, here with `GetWeather`, his `Anthropic::BaseTool` subclass, and matches `Anthropic::Streaming::InputJsonEvent`. Its `partial_json` is the incremental JSON, and its `snapshot` is the full JSON so far. The parsed tool calls come afterward from `stream.accumulated_message`, filtered for `Anthropic::ToolUseBlock`.

```ruby
stream = client.messages.stream(
  model: "claude-sonnet-5-6",
  max_tokens: 1024,
  tools: [GetWeather.new],
  messages: [{role: :user, content: "What's the weather in Fresno, CA?"}]
)

stream.each do |event|
  case event
  in Anthropic::Streaming::InputJsonEvent
    puts(event.partial_json) # Incremental JSON
    puts(event.snapshot)     # Full JSON so far
  else
  end
end

tool_uses = stream.accumulated_message.content.grep(Anthropic::ToolUseBlock)
```